**Testing a proxy certificate in Claude Code for VS Code**

To check whether the Claude Code VS Code extension, version 2.1.307 or later, now trusts your TLS-inspecting proxy, first reload with **Developer: Reload Window**. Next, try one of the two affected features: begin a voice dictation recording, or go to the **Cloud** tab. If **Reconnect** is offered, click it. A repeat of the error can mean that Claude Code can't use the certificate file, and the log then explains why. Open it with **Claude Code: Show Logs** and look for the line that mentions `NODE_EXTRA_CA_CERTS`.